**List Compliance Roles (Claude Compliance API)**

List Compliance Roles is an endpoint in the Roles group of the Claude Compliance API. It is called with the HTTP method GET and lists the roles of one organization. The path carries a single placeholder, `org_uuid`, which identifies the organization whose roles are listed:

```
GET /v1/compliance/organizations/{org_uuid}/roles
```

No `role_id` appears in this path, because the request covers the organization's roles as a collection.